**`pluginver_` IDs on a plugin and the fields that follow one of them**

`pluginver_` is the prefix of the two version IDs on a plugin object in the Claude Enterprise Plugins API. `served_version_id` points to the version members are served, and `latest_version_id` points to the newest version. Six other fields, `display_name`, `description`, `manifest_version`, `content_scan`, `components`, and `reach`, describe the served version. Because of this, one call to `GET /v1/organizations/plugins` shows what members are being served; a newer version that is not served is not what those six fields describe.